**Advisors that produce `advisor_redacted_result`**

`advisor_redacted_result` is the `content` type inside an `advisor_tool_result` block when the advisor, the model consulted through the Claude API's beta advisor tool, encrypts its output. The advisors that do so, by family:

- Opus: Claude Opus 5.6, 5.5 and 5
- Fable: Claude Fable 5.2, 5.1 and 5
- Mythos: Claude Mythos 5.2, 5.1 and 5
- Sonnet: Claude Sonnet 5.6 and 5.5
- Haiku: Claude Haiku 5.5

The advice is stored in `encrypted_content`. A developer can replay that value on later turns but cannot read it, and an unchecked read of `.text` yields nothing.